**Q: To allow for dropouts I've always just added the dropout percentage on top of N. Does Anthropic's clinical-trial-protocol skill do the same?**

No, it divides instead. The clinical-trial-protocol skill in the anthropics/healthcare repository divides the sample size by one minus the dropout rate and applies this per arm:

```
Adjusted N = N / (1 - dropout rate)
Adjusted N per arm = [n_per_arm] / (1 - [dropout]) = [adjusted_n_per_arm]
Total enrollment: [adjusted_n_total]
```

The expected dropout rate is typically 15%, and the protocol supports it by citing similar trials that show dropout rates. The stated rationale for the adjustment is to account for participants lost to follow-up, withdrawals and missing data.